**I thought a user profile on Claude Platform could be deleted at any time. A teammate says workspaces can block it. Who's right?**

Your teammate. While a user profile (an end customer's `uprof_` record) is attached to a workspace, `DELETE /v1/user_profiles/{id}` is refused with a `400`. You have to archive every workspace that has the profile attached before the delete is accepted.

Archiving can be done through the Admin API, which needs admin access, or in the Claude Console. Think it through first, because it has three consequences:

- It can't be undone.
- All requests through that workspace stop.
- You can no longer reach the workspace's files or batch results.